In Step 7 of its workflow, the breakdown-diagnosis skill from Anthropic's Claude for Manufacturing plugin cites the specific prior work orders behind each candidate cause. It gives the actual work order numbers and close-out notes, so the technician can read what was done last time instead of taking a ranked list on trust. A candidate with no citation stays in the list, since the skill considers an experienced hunch worth stating, but it is labelled as a guess and marked as reasoning rather than evidence.